**Server unreachable after `helm upgrade` of self-hosted Claude Managed Agents**

*I scaled our servers to zero for the maintenance window and ran the normal `helm upgrade`, assuming Helm always brings them back. We use autoscaling, and I connect through a port-forward. Now nothing answers. What did I miss?*

Two things in your Kubernetes setup need extra handling.

The first is autoscaling. On a deployment that uses it, the usual `helm upgrade` leaves stopped servers stopped. There is a separate two-step procedure for autoscaled servers, and you need to follow it to get them running.

The second is the port-forward. If `kubectl port-forward` is how you reach the server, restart that command after upgrading the server chart and the sandbox chart.

With both done, start a session and ask the agent to run a command to check that the new release works.